"System prompt" and "system card" sound alike, yet for Claude Opus 4.8 they name two separate documents. The system prompt page (https://platform.claude.com/docs/en/release-notes/system-prompts/overview#claude-opus-4-8) displays the prompt that the model uses on claude.ai and the Claude apps. The system card (https://www.anthropic.com/claude-opus-4-8-system-card) has another subject entirely, namely the model's safety evaluations and the deployment decisions made for it.